At a regional museum, the web developer, Tomasz, keeps getting pulled off his projects to make small text edits, while the communications staff complain that they can't change their own pages. Browsing the Claude marketplace, he comes across the Agility CMS connector and wants to know what kind of product sits behind it.

The listing answers in one sentence: Agility CMS is "a headless content management system built for teams that want marketers in control and developers unblocked." That description is the listing's own, and it names both sides of the museum's problem. The connector itself is an MCP server, a set of tools for AI assistants, that gives authenticated access to Agility instances. It is useful to a team that has an Agility account, since it signs in against that existing account.